Request options are not always written directly in a call; some projects collect them in a dictionary first. For that reason, an upgrade from `anthropic` Python SDK 0.x to 1.x checks quoted dict keys as well as keyword arguments when hunting for removed sampling parameters. The test for each match is whether its value ends up in an Anthropic SDK call. The three parameters that 1.x removed are `top_k`, `top_p` and `temperature`.